**Claude Code rejected `gitlab.example.com/your-group/your-marketplace.git` when I added it as a plugin marketplace. I assumed the protocol was optional, like in a browser.**

It's required here. Without a prefix, Claude Code reads that address as GitHub `owner/repo` shorthand and rejects it. Include `https://` on every URL you pass to `/plugin marketplace add`:

```text
/plugin marketplace add https://gitlab.example.com/your-group/your-marketplace.git
```

If you reach the repository over SSH, use the `git@host:path` form instead. The shell command `claude plugin marketplace add` takes the same sources, so write the address the same way there.